Grading rules for a Claude-based changelog generator live on a team wiki page that nobody opens while reading eval results. New teammates keep guessing what counts as a complete changelog entry.

Claude API hillclimb evals have a place for those rules inside the state that feeds the report. `metrics_md` is an optional top-level field of `state.json` (hillclimb state schema v2), the file an adapter hands to the renderer of `report.html`. It is a single string holding a free-text rubric written in markdown:

```json
"metrics_md": "**complete**: mentions every merged change.\n\n**concise**: one line per change."
```

The required `metrics` array still defines what each example is graded on in structured form, with ids and kinds. `metrics_md` adds the prose explanation beside it. Leaving the field out causes no failure, because the renderer hides whatever is absent.